**`stop_details` with and without Resumable Messages**

`stop_details` is a field of Claude Messages API responses that adds information about why generation stopped. On a standard request it is `null` for `end_turn`, `max_tokens`, `tool_use` and every other stop reason except `refusal`. A request that enables Resumable Messages, which are in beta, changes this: each response then has `stop_details`, and its `type` is a repeat of `stop_reason`. An `end_turn` response under the beta therefore has a `stop_details` whose `type` is `end_turn`.